The `auto` permission policy in Claude Managed Agents (beta header `managed-agents-2026-04-01`) is a policy under which a tool call can pause and wait for approval. For the built-in toolset it can be set in the `default_config` of the `agent_toolset_20260401` entry. If nobody is watching the run, a paused call should be answered `deny`. Answering `allow` to every paused call is never the right handling.

```json
{
  "type": "agent_toolset_20260401",
  "default_config": { "permission_policy": { "type": "auto" } },
  "configs": [
    { "name": "web_fetch", "enabled": false },
    { "name": "web_search", "enabled": false }
  ]
}
```